**My streamed token totals look too high**

*I add up `usage` from every `message_delta` event to log tokens per Claude request. Some totals seem inflated. Each event reports just its own tokens, right?*

No, and that would explain the inflation. In a Claude Messages API stream, the token counts in the `usage` field of `message_delta` are cumulative. Each value is a running total, not an increment for that single event.

A stream has one or more `message_delta` events, so summing them counts the same tokens repeatedly whenever there is more than one. As an illustration, if one event reports a count of 40 and a later one reports 100, the total is 100, not 140. Overwrite your stored count with each new value instead of adding to it.